**Q: I added a command to `sandbox.excludedCommands` in my project settings, and Claude Code acts as if the entry isn't there. Surely project settings always count?**

They do not always count for this setting. Claude Code 2.1.282, released September 24, 2026, changed `sandbox.excludedCommands`, the list of commands excluded from the sandbox, to ignore entries from project and local settings in these cases:

- Managed settings set `allowUnsandboxedCommands: false`.
- Settings passed with `--settings` set `allowUnsandboxedCommands: false`.
- Managed settings set `allowManagedDomainsOnly: true`.

Check whether your administrator's managed settings, or the `--settings` value you launch with, contains one of these. If so, your project and local entries are being skipped by design.